**Where an "Action failed:" message comes from**

A result message beginning "Action failed:" in the Claude Agent SDK's email-agent demo (anthropics/claude-agent-sdk-demos, TypeScript) means that the code behind a clicked chat action threw an error. The text after the colon is `error.message`, and the result carries `success: false`. The Actions Specification (v2) produces this by awaiting the template's handler function inside `try` and returning from `catch`, which is its handler errors case:

```typescript
try {
  result = await handler(params, context);
} catch (error) {
  return { success: false, message: `Action failed: ${error.message}` };
}
```